**Code review: a retry loop for Compliance API Delete project**

The Python function below decides what to do after a Compliance API Delete project call on a claude.ai project in the new projects experience (Claude Enterprise only). It takes the HTTP status, or `None` for a timeout, and the response headers with lowercase names.

```python
def next_step(status, headers):
    if status == 200:
        return "done"
    if status is None or status >= 500:
        return "retry with backoff"
    if status == 429:
        return "retry now"
    if headers.get("x-should-retry") == "false":
        return "stop"
    return "stop"
```

**Comment 1: the header check is too late.** The retry rules are ordered and the first match wins. An `x-should-retry: false` header means the call must not be repeated, and it outranks the 5xx and 429 rules. As written, a 503 carrying the header gets retried.

**Comment 2: 429 needs a wait.** The client should hold off for at least `retry-after` seconds, and back off if it is answered with 429 again.

**Comment 3: report 409 separately.** A 409 Conflict means nothing was deleted. It appears when a session blocks the delete, for example the session of a thread connected to the owner's computer, and it can appear when the project has over 5,000 sessions.

The timeout and 5xx branch is right once it sits below the header check.

```python
def next_step(status, headers):
    if status == 200:
        return "done"
    if headers.get("x-should-retry") == "false":
        return "stop"
    if status is None or status >= 500:
        return "retry with backoff"
    if status == 429:
        return f"wait at least {headers['retry-after']} seconds, then retry"
    if status == 409:
        return "refused: nothing deleted"
    return "stop"
```

The caller passes empty headers on a timeout and adds backoff for repeated 429 responses.